The `anthropic-java` artifact is the Anthropic Java SDK, and it is how Java applications work with Claude Managed Agents (a beta feature for creating agents, environments and sessions). Maven resolves it under the groupId `com.anthropic`. The Managed Agents examples for Java use version `3.24.0`, declared in the project's dependencies like this:

```xml
<dependency>
    <groupId>com.anthropic</groupId>
    <artifactId>anthropic-java</artifactId>
    <version>3.24.0</version>
</dependency>
```